**Q: I'm halfway through typing a long prompt in Claude Code and realize I want a different model for it. Is there a shortcut for that?**

There is. Claude Code 2.0.65, released December 11, 2025, added the ability to switch models while writing a prompt. The key combination depends on your operating system:

- On Linux and Windows, press alt+p.
- On macOS, press option+p.

The letter is p on all three platforms, and only the name of the modifier key differs. If you aren't sure that you have 2.0.65 or later, `claude --version` prints your installed version.